Update Bundle Repositories (`POST /v1/organizations/claude_tag/bundles/{bundle_id}/repositories`) is the beta Claude Tag endpoint in the Claude API that replaces a Bundle's two GitHub repository lists, one granting Claude write access and the other granting read-only access. When a repository is to be moved from one of these lists to the other, the request must send both lists. The requirement holds in either direction, from write access to read-only or from read-only to write access.